**Stating exact commands for a Skill's scripts**

When an Agent Skill bundles scripts, its step-by-step instructions spell out each command for Claude, arguments included. These four Python commands run in order:

```bash
python scripts/analyze_form.py input.pdf
python scripts/validate_fields.py fields.json
python scripts/fill_form.py input.pdf fields.json output.pdf
python scripts/verify_output.py output.pdf
```

The first command writes the extracted form fields to `fields.json`. Between the first and second, Claude edits that file to supply a value for each field. Validation errors must be fixed before the fill command runs. With the editing step counted, these form the five-step PDF form filling workflow.